**Picking the model that reviews auto mode actions**

To have a model of your choice check Claude's actions in Claude Code auto mode, rather than the default classifier model, supply its full model ID. An ID in your cloud provider's own format is also valid. The setting is available from Claude Code v2.1.302 onward, and the ID goes in the `CLAUDE_CODE_AUTO_MODE_MODEL` environment variable. Actions that the server handles through server-side review are checked by the server, not by the model you name.